**Per-user settings for Claude Desktop in one JSON object**

Suppose Alice on the trading team should use the company gateway with `claude-opus-5` and `claude-sonnet-5`, connect to an internal MCP server, and have telemetry tagged with her email and team. Her organization's HTTPS configuration endpoint can return all of it at once:

```json
{
  "inferenceProvider": "gateway",
  "inferenceGatewayBaseUrl": "https://llm-gateway.example.corp",
  "inferenceCredentialKind": "interactive",
  "inferenceModels": ["claude-opus-5", "claude-sonnet-5"],
  "managedMcpServers": [{ "name": "internal-tools", "url": "https://mcp.example.corp/sse", "transport": "sse" }],
  "allowedEgressHosts": ["*.example.corp", "pypi.org"],
  "otlpResourceAttributes": { "user.email": "alice@example.corp", "team": "trading" },
  "expiresAt": 1778700000
}
```

With every managed-configuration key at the top level, this is a Claude Desktop bootstrap response in the flat format. Releases older than 19.28495.0 need renamed keys under their earlier names.